The effort parameter decides how thoroughly Claude reasons about each step of a task. A task budget, which is a Claude API beta enabled by the header `task-budgets-2026-03-13`, addresses a different quantity: it caps the total work across an agentic loop, as an advisory token allowance. Neither setting replaces the other. A request to claude-opus-5-6 can carry both, because one governs the individual step and the other governs the loop as a whole.

```json
{"effort": "high", "task_budget": {"type": "tokens", "total": 64000}}
```

That object is the value of `output_config`.